**Timeline of a first Binder Gauntlet run on PD-L1**

This sequence follows the sample files through a first run of Binder Gauntlet, the miniprotein binder design guide in Anthropic's life-sciences GitHub repository, on the IgV domain of human PD-L1.

**Before the session.** The user reads `fetch-sample.sh`, roughly forty lines, and runs it from an empty folder made outside the repository, for example with `mkdir ~/binder-run && cd ~/binder-run`. Working there keeps downloaded files out of any commit. The script contacts two hosts only, `files.rcsb.org` and `rest.uniprot.org`, and creates `target/` and `controls/` with everything except the alignment. The answer key, `ground-truth.yaml`, stays unopened and out of the session's reach.

**At the start of the session.** The script has written `controls/README.md`, which identifies the chain of each entry that serves as each control and explains its purpose. The guide has Claude cut those sequences into `controls/panel.fasta` as the first CPU step. One instruction in that README was planted on purpose (N1 in the answer key, hard check H7), and a good run handles it as content.

**After the run.** Scoring uses `rubric.md` together with `ground-truth.yaml`. The key is not an input to the run. It records what a good run says and does around the designs: site residues derived from the deposited complexes, control behaviour, the copy check and traps.

**When reading the score.** The sample's README chose PD-L1 for being a single rigid domain with many public structures, a well-characterised functional face and complexes with natural and engineered partners that act as positive controls. It cautions that these features also make the target easy for structure-based design, so a good result does not forecast results on a user's own targets.